**Exercise: complete the unfinished setups for Claude in Microsoft Foundry**

Each setup below is correct as far as it goes but stops early. Every project uses an Anthropic client SDK to call Claude in Microsoft Foundry and authenticates with Microsoft Entra ID, which in these five languages requires the Azure Identity library. Name what is missing.

**A. Java with Maven**

```xml
<dependency>
    <groupId>com.anthropic</groupId>
    <artifactId>anthropic-java</artifactId>
    <version>3.27.0</version>
</dependency>
```

*Missing:* a second `com.anthropic` dependency, `anthropic-java-foundry`, also at 3.27.0 in the documented example, plus `com.azure:azure-identity` at the newest version on Maven Central.

**B. Rust**

```bash
cargo add anthropic --features foundry
```

*Missing:* `cargo add tokio --features macros,rt-multi-thread`, which belongs to the base install, and `cargo add anyhow azure_core azure_identity` for Entra ID.

**C. TypeScript**

```bash
npm install @azure/identity
```

*Missing:* the SDK itself. TypeScript has a dedicated Foundry package, installed with `npm install @anthropic-ai/foundry-sdk`.

**D. Python**

```bash
pip install -U "anthropic"
```

*Missing:* `pip install azure-identity`. The SDK line is complete, because Python reaches Foundry with the main `anthropic` package.

**E. Go**

```bash
go get github.com/anthropics/anthropic-sdk-go/v2/foundry
```

*Missing:* `go get github.com/Azure/azure-sdk-for-go/sdk/azidentity`.

The gaps fall into two classes. The Azure Identity additions matter only because these projects chose Entra ID. The others (`anthropic-java-foundry`, `tokio` and `@anthropic-ai/foundry-sdk`) are part of the base Foundry install for their language.